**Does decrypting at the load balancer break the check?**

At an online bookshop, Hannah's load balancer decrypts all inbound traffic before passing it to the application. She worries that this hop will invalidate the signed notifications her inventory agent is about to receive, and she considers building a special passthrough route.

She does not need one. Webhooks in the Model Context Protocol (MCP) Events extension, specified in SEP-3415 (created 2026-10-05, status Final), allow intermediaries to terminate TLS. The HMAC signature covers the raw body and the timestamp, so nothing in the verification path depends on end-to-end TLS. Her application computes the HMAC over the raw body bytes, never over re-serialized JSON.

The registered address still has to be secure. `https` is mandatory for `delivery.url`, and a server MUST reject an `events/subscribe` request with a non-`https` URL, answering `InvalidParams`.